The `anthropic-workspace-id` header is where the Claude Platform on AWS example for Download Skill Version Content (beta) puts the workspace ID:

```bash
-H "anthropic-workspace-id: $ANTHROPIC_AWS_WORKSPACE_ID"
```

The Google Cloud (Anthropic managed) example for the same zip archive download omits that header. It writes the project and workspace ID into the URL path, in the form `/v1/projects/{project}/locations/global/workspaces/{workspace}/invoke/...`.